The team wiki at a furniture-design startup has a template for every tool in use, with a row labeled "HIPAA status." A new hire documenting the agent that renders product mockups on the office workstation writes "eligible, since commands run on our hardware," and asks a colleague to check it.

The entry should read "Not eligible." The agent uses self-hosted sandboxes, the beta Claude Managed Agents feature that runs tool calls on infrastructure you control, and self-hosted sandboxes are not eligible for HIPAA. The ineligibility applies to all Managed Agents sub-features, so switching to Anthropic-managed cloud sandboxes would leave the row unchanged.

The location of the hardware doesn't keep the session local. Claude runs on Anthropic's side, and tool inputs and outputs flow to Managed Agents so the model can receive results.